**Question: I ran `npm run typecheck` on my change to the copilot-kit-ag-ui demo and it passed. Is that enough to call it verified?**

Not by the demo's own standard. The copilot-kit-ag-ui demo, found under `managed-agents/` in Anthropic's claude-quickstarts repository, ships a Claude Code skill named `verify`, described as "Build and drive the copilot-kit-ag-ui demo to verify changes end-to-end." That skill instructs Claude to build the real server and drive it. On type checking it is blunt: "`npm run typecheck` is CI's job, not evidence." A passing typecheck therefore doesn't count as showing that your change works. The skill expects the server to be built, started and exercised with actual requests.